Who actually provides bash and file editing once an agent's commands run on a customer's hardware? A university lab asks this while moving its genome-pipeline agent onto the department's compute cluster.

In a Claude Managed Agents (beta) `cloud` environment, the built-in tools arrive via `agent_toolset_20260401`. A `self_hosted` environment shifts that responsibility to the lab's worker, the process that long-polls Anthropic's work queue and executes tool calls locally.

The worker can supply the tools in three ways:

- `EnvironmentWorker`, the SDK helper for Python, TypeScript and Go, comes with a default set.
- `beta_agent_toolset(env)` is another source of the built-in tools.
- The `ant` CLI worker has a fixed set.

`web_search` and `web_fetch` are separate from this: Anthropic's servers run them in both environment types.